**Q: So when a customer is ready to pay, the Claude commerce shopping agent writes out the checkout link in its reply?**

No, the model never sees the checkout URL. In the shopping agent from the anthropics/commerce-agents repository, checkout hands off: the backend returns the URL and the host application renders it.

What the customer gets is a checkout card. It links either to the business's own checkout route or to the platform's hosted checkout URL, and on a marketplace there is one such URL per seller. This fits the rest of the repository, where nothing places an order or charges a card, and `checkout` renders the cart for the host to complete.